A junior developer at a logistics firm is writing a function that removes finished Claude Managed Agents sessions. He has drafted a request body containing the ID and is wondering what other fields the server needs in order to know which session he means.

He can drop that draft. The beta Delete Session endpoint of the Claude API identifies its target through the URL. It takes a single path parameter, `session_id`, which is a string, in the route `DELETE /v1/sessions/{session_id}`. For a session whose ID is `sesn_011CZkZAtmR3yMPDzynEDxu7`, the address becomes:

```
https://api.anthropic.com/v1/sessions/sesn_011CZkZAtmR3yMPDzynEDxu7
```

His function therefore needs one input, the ID string, which it places at the end of the path. Because the session named there is deleted permanently, the value he inserts has to be the right one.